Scheduled tasks in Claude Cowork run work on a recurring timetable, such as every weekday at 5pm. There are two ways to create one: ask Claude to set it up, or open Scheduled in the sidebar. One condition applies when the task uses a folder on your computer. The computer must stay on and awake, with the Claude desktop app open, so that Claude can access the folder.